**Which `using` lines a C# batch program needs**

Red squiggles cover a new file in a ski resort's back-office project. The developer pasted in code that sends many trail descriptions to Claude together, but he copied only the body and left the top of the file behind.

That code uses the Message Batches API in the Anthropic C# SDK, which submits many message requests as one batch. A program that creates a batch, waits for it and prints the results opens with six imports:

```csharp
using System;
using System.Linq;
using System.Threading.Tasks;
using Anthropic;
using Anthropic.Models.Messages;
using Anthropic.Models.Messages.Batches;
```

Three come from the SDK: `Anthropic`, `Anthropic.Models.Messages` and `Anthropic.Models.Messages.Batches`. The remaining three are standard .NET namespaces. `System` supplies `Console` and `TimeSpan`, `System.Threading.Tasks` supplies `Task.Delay` for the wait between status checks, and `System.Linq` supplies the `Select` and `OfType` calls that pull text out of each reply.